**Limiting advice across a long multi-turn session**

A long-running agent may be allowed only so many consults of the stronger model over a whole conversation. The counting happens in your own code, and when the allowance is spent, later requests simply omit the tool. History needs no cleanup, because past `advisor_tool_result` blocks do not have to be stripped. Applications that return earlier thinking blocks should set `prefix_mismatch_behavior` to `"drop_block"`, or the changed `tools` list can trigger a 400 error. This pattern applies to the beta advisor tool (`advisor_20260301`) in the Claude Messages API.